An IT administrator at a logistics firm keeps a spreadsheet of the department labels that staff can put on their Claude projects. The sheet has drifted out of date, and she wants the real list straight from the organization's settings.

The Claude Admin API has an endpoint for this, List Project Tag Values. A project tag key can carry a list of values, and the endpoint reads that list back:

```
GET /v1/organizations/apps/project_tag_keys/{project_tag_key_id}/values
```

She substitutes the key's ID, which starts with `tkey_`. The values arrive ordered by their lower-case form, so capital letters don't change where a value sits. The call needs an organization-level Admin API key with the `read:project_tags` scope and the header `anthropic-beta: ce-project-tags-2026-10-09`. The Admin API for project tags is in beta for eligible Claude Enterprise organizations.